Impatient to see results, Tomás configures his test script to send a large batch of cases to Claude on Vertex AI all at once. Part of the run fails with rate limiting errors, and he is left with an incomplete set of scores for his recipe-tagging prompt.

The script is a prompt evaluator, a tool that tests a prompt automatically, and the setting at fault is concurrency: the number of requests in flight at the same time. Claude Academy's course Claude with Google Cloud's Vertex AI advises being mindful of API rate limits when setting up an evaluator. Start low, with 1 to 3 concurrent requests, and raise the number only if no rate limiting errors occur. Tomás drops his setting to 2, reruns the evaluation, and considers a higher value only after a run finishes without those errors.